**`ZoomVideo.checkSystemRequirements()` and `ZoomVideo.createClient()`**

`ZoomVideo.checkSystemRequirements()` is the optional browser compatibility check in the Zoom plugin's Session Join Pattern for the web Zoom Video SDK. It runs after `ZoomVideo.createClient()`, which returns a singleton client, and before `client.init()`. The result has a `video` flag and an `audio` flag, and the example throws "Browser not compatible" when either one is false. All of this sits inside `initializeSDK()`, a function that the example says to call once.

```javascript
client = ZoomVideo.createClient();

const compatibility = ZoomVideo.checkSystemRequirements();
if (!compatibility.video || !compatibility.audio) {
  throw new Error('Browser not compatible');
}
```